Dev built an internal server that lets Claude Desktop look up the parts catalog at his bicycle manufacturer. It checks a request header rather than sending anyone to a login page. While adding it for the company, he hesitates over the sign-in dropdown and wonders whether he must pick one of its options.

He should leave it alone. On the **Connectors** page under **Desktop 3P** in the Enterprise Admin Console, each remote entry under **Managed MCP servers** has an **OAuth** menu. That menu stays set to **None** for a server that authenticates with request headers, as Dev's does, and for a server that needs no sign-in at all.

The other entries he sees in the menu are **Auto-register (dynamic client registration)**, **Bring your own client**, and **Anthropic-hosted client identity (requires Claude.ai sign-in)**.